Take two customers of a platform that offers Enterprise Frontier Safeguards (EFS). The first was eligible on the day the platform began serving them with EFS but no longer appears in the current listing; that customer keeps eligibility unless Anthropic says otherwise. The second hasn't received the eligibility mark yet. Before marking the second customer, the platform checks for a new version and uses it. The document consulted for that decision is the EFS eligibility list.